One decision, answerable in a word or two, closes every check-in, for example "Fold returns next? yes / merge orders and shipping first". Above it come a `## Check-in:` heading and the sections Found, Recommend and Need from you, kept to roughly fifteen lines and one small table at most, or roughly twenty-five lines after a change. Details, and questions only an owner can answer (listed under "Open questions for owners"), go in `single-loop/PLAN.md`. This format comes from the single-agent-loop skill in Anthropic's anthropics/single-agent-loop-kit; step 1's requests for eval-building material also stop the work but skip it.